An alert that must fire the moment an Anthropic reviewer opens a message cannot be built on Claude Platform's audit records of staff access. The delivery commitment is 2 business days, counted from the view or the preservation being recorded. A newly visible record can consequently carry an `accessed_at` timestamp that is already 2 business days old. The records in question are the `anthropic_access` (human view) and `cmek_preserve` (content preservation) events that Access Transparency places on the Compliance API Activity Feed.